Samuel coordinates a rollout in which a dozen teams connect their code repositories to Claude Security. To report progress, he messages each team lead weekly and asks which repositories they have hooked up so far.

The Claude Compliance API activity feed can replace those messages. Adding a repository to a Claude Security scan project is recorded as `claude_security_scan_project_asset_added`, returned as a `ClaudeSecurityScanProjectAssetAdded` object. The word "asset" refers to the repository. Samuel filters by that type:

```http
GET /v1/compliance/activities?activity_types[]=claude_security_scan_project_asset_added
```

Each activity carries `actor` (who added it), `asset_id` (the repository's asset ID, for example "asst_..."), `scan_project_id` (the project that the repository was added to, for example "spj_...") and `workspace_id`. Grouping the results by `scan_project_id` shows the additions made to each project. He pages until `has_more` is `false`, since a short page does not mean that the list has ended.